The S&P Global funding-digest skill's `sector-seeds.md` sorts its seeds, the starter companies for a sector query, under five sectors. Technology / Software covers AI / Machine Learning, Cybersecurity, Cloud Infrastructure / DevTools, Fintech and Vertical SaaS. Healthcare / Life Sciences holds Biotech / Pharma, Digital Health and Medical Devices. Energy / Climate has Climate Tech and Clean Energy. Consumer contains E-Commerce / Marketplace and Consumer Social / Media. Industrials / Logistics includes Logistics / Supply Chain, Robotics / Automation and Space / Aerospace.